**AWS Marketplace as a Claude plugin**

The Claude marketplace on claude.com includes a plugin called AWS Marketplace, presented with the line "Discover, evaluate, and buy solutions for the cloud." Its purpose is to let a user reach AWS Marketplace directly from Claude and carry out three activities there: discovering cloud solutions, evaluating them and procuring them.

The listing refers to the integration as AWS Marketplace MCP and describes the catalog behind it as over 30K software, data and services offerings. Within that catalog, the listing says, the plugin helps a user find a technology solution, compare alternatives and request private offers from sellers. It also promises guidance during browsing. As a user explores the AWS Marketplace catalog, the plugin is said to supply contextual suggestions, relevant insights and next-best-action suggestions, all within Claude.

The listing names 11 tools, in this order:

1. `ask_aws_marketplace`
2. `generate_aws_marketplace_file_upload_url`
3. `get_aws_marketplace_uploaded_files`
4. `delete_aws_marketplace_uploaded_file`
5. `get_aws_marketplace_recommendations_report`
6. `get_aws_marketplace_comparisons_report`
7. `get_aws_marketplace_evaluation_report`
8. `delete_aws_marketplace_conversation`
9. `get_aws_marketplace_solution`
10. `get_aws_marketplace_related_solutions`
11. `search_aws_marketplace_solutions`

Every name contains the string `aws_marketplace`, preceded by a verb: `ask`, `generate`, `get`, `delete` or `search`. The verb `get` is the most common, opening six of the eleven names, while `delete` opens two and the other three verbs appear once each.